A new hire at a fitness-class booking startup is told that the app's scheduling assistant calls Claude through Vertex AI. Reading Anthropic's docs on her first day, she keeps meeting a long product name with "Google managed" in parentheses and wonders whether it describes some other service.

It describes hers. "Claude Models on Google Cloud (Google managed)" is the name that Anthropic's docs give to Claude on Google Cloud Vertex AI. Material under that name applies to the startup's integration, along with the Vertex AI feature availability: messages, streaming and tool use are GA there, for instance, while web fetch is not supported.

The words in parentheses need a careful read. A nearly identical name, Claude Models on Google Cloud (Anthropic managed), refers to a different offering whose feature availability is described separately.